# Code review: a SessionStart install script for Claude Code cloud sessions

A SessionStart hook is a command Claude Code runs after launch whenever a session starts or resumes. This draft of `scripts/install_pkgs.sh` is called from such a hook and is meant for cloud sessions only.

```bash
#!/bin/bash
cd "$CLAUDE_PROJECT_DIR" || exit 1
apt update && apt install -y shellcheck
npm install
sha256sum package.json > node_modules/.install_pkgs.sha256
```

**1. Nothing restricts it to the cloud.** Hooks also fire locally. `CLAUDE_CODE_REMOTE` is `true` in a cloud session's VM and never `true` on a local machine, so begin with:

```bash
if [ "$CLAUDE_CODE_REMOTE" != "true" ]; then
  exit 0
fi
```

**2. ShellCheck belongs elsewhere.** A CLI tool that isn't pre-installed provisions the VM, which is the job of the cloud environment's setup script. Hooks suit project setup such as `npm install`.

**3. The hashes are written but never checked, and they are saved even after a failure.** Check first, remove stale hashes so that a failed install is retried next time, and save only on success:

```bash
hashes=node_modules/.install_pkgs.sha256

if ! sha256sum --check --status "$hashes" 2>/dev/null; then
  rm -f "$hashes"
  if npm install; then
    sha256sum scripts/install_pkgs.sh package.json package-lock.json > "$hashes" || rm -f "$hashes"
  fi
fi
```

With this version, a missing hash file in a cloud session is the cue to ask Claude to run `npm install` and report the error.

**4. The list of hashed files is too short.** The fix adds the lockfile and the script itself. If `npm install` also reads a workspace's `package.json`, an `.npmrc`, or inputs to a `postinstall` script, append those to the saving command, or the old packages will survive changes to them.